**Q: I'm always forgetting what I named things. If I connect an AI assistant to Kiteworks with the Kiteworks MCP Server, can it still track down a document when I only remember what's in it or roughly when it's from?**

It can search on both of those. The search feature of the Kiteworks MCP Server, a plugin that links AI assistants to Kiteworks through the Model Context Protocol (MCP), finds items by name, path, content, or date range. Content search suits the case where you remember the wording, and a date range suits the case where you remember the period. According to the Claude marketplace listing, search covers folders as well as files.